**Q: I thought the Claude API only had Python and TypeScript libraries. Our backend is Go with some Rust. Do we have to hand-roll HTTP calls?**

No, both of your languages have a client SDK. The Claude API has SDKs for eight languages: Python, TypeScript, C#, Go, Java, PHP, Ruby, and Rust. Note that the Rust SDK is in beta. An SDK also saves some work over raw HTTP. In Go, for instance, `client.Beta.Sessions.ListAutoPaging()` follows the `next_page` cursor for you and walks through every session in the beta Sessions API for Claude Managed Agents. The SDK overview is at `https://platform.claude.com/docs/en/cli-sdks-libraries/overview`.